**A teammate told me self-hosted workers wait 30 minutes on an idle session by default. True everywhere?**

That figure holds only for workers that the `cma-sandboxes` Helm chart starts. In Claude Managed Agents (beta), the idle limit is how long a worker waits on an idle session before finishing with it, and the starting value depends on how the worker was launched:

- **`ant` CLI worker:** 60 seconds, changed with `--max-idle`.
- **SDK `EnvironmentWorker`:** 60 seconds, changed with `max_idle` in Python, `maxIdleMs` in TypeScript, or `MaxIdle` in Go.
- **`cma-sandboxes` Helm chart:** 30 minutes, changed with the chart's `sandbox.idleTimeout` setting.

With an `--on-work` script, `ant beta:worker poll` ignores `--max-idle`. Pass the flag to the `ant beta:worker run` command that your script starts.